**I wrote `ttl: "1h"` right under `text` in my Claude system block. Is that the correct nesting?**

It sits one level too high. In the Claude API's manual prompt caching pattern, each block of the `system` array has three sibling keys: `type: "text"`, `text` and `cache_control`. The `ttl` (time-to-live) setting is not a fourth sibling. It belongs inside the `cache_control` object, next to `type: "ephemeral"`.

In TypeScript, the field that you pass to `client.messages.create` should read:

```typescript
system: [
  {
    type: "text",
    text: "You are an expert on this large document...",
    cache_control: { type: "ephemeral", ttl: "1h" },
  },
],
```

Two keys are named `type` here: the outer one identifies the block as text, and the inner one belongs to the cache setting. Leaving `ttl` out of `cache_control` gives the default lifetime of 5 minutes.